**Claude Ship: Questions and Answers**

*What does Claude Ship do?*
It is an Anthropic product that helps automate pull requests on GitHub. Its three agents, Code Review, PR Steward and Claude Approvals, can review pull requests, work on fixes, and approve those that the team's policy allows.

*Does it matter who wrote the code?*
No. The agents work on code from a person and on code from a coding agent.

*Will it catch every problem?*
Anthropic says it may not. Because Claude Ship uses AI, it may miss bugs, security vulnerabilities or other issues.

*Who can get it?*
Claude Team and Enterprise customers using GitHub have access to the beta. It is unavailable to organizations that have Zero Data Retention, the HIPAA configuration or customer-managed encryption keys.

*Does PR Steward respond only to Code Review?*
PR Steward, a beta agent, acts on feedback from three places: Code Review, other review tools and human reviewers. As the main branch changes, it also keeps pull requests current. It can begin by itself or wait until a developer asks.

*What can a developer without admin rights do?*
That developer can run `/ship` in Claude Code on a change they have made. Claude then reviews the change and works on feedback and failing checks to help ready it for merging. Whether it can merge depends on the developer's permissions and the repository's branch rules. An admin can turn on Claude Ship when the team wants this under one policy.